# Support reply: will our tool previews survive a model or cloud change?

**Customer question.** "We use fine-grained tool streaming (`eager_input_streaming: true`, which streams tool input unbuffered and unvalidated) with `claude-sonnet-4-6` on the Claude API. We may change models and move to another cloud. Where does the feature work?"

**Reply.** Your current model is supported, and so are the other Sonnet options: `claude-sonnet-5`, `claude-sonnet-5-5` and `claude-sonnet-5-6`.

If you go to Opus, the supported IDs from oldest version number to newest are `claude-opus-4-5-20251101`, `claude-opus-4-6`, `claude-opus-4-7`, `claude-opus-4-8`, `claude-opus-5`, `claude-opus-5-5` and `claude-opus-5-6`. Haiku has two: `claude-haiku-4-5-20251001` and `claude-haiku-5-5`.

Support reaches beyond those three families. For Fable, you can use `claude-fable-5`, `claude-fable-5-1` or `claude-fable-5-2`. For Mythos, the list is `claude-mythos-preview`, `claude-mythos-5`, `claude-mythos-5-1` and `claude-mythos-5-2`.

As for platforms, the feature carries stable status on the Claude API that you use now. On AWS it is stable on Claude Platform on AWS, Amazon Bedrock and Amazon Bedrock (bedrock-runtime). On Google it is stable for both variants of Claude Models on Google Cloud, Anthropic managed and Google managed. Microsoft Foundry is stable as well.

One condition relates to model choice: fine-grained tool streaming is eligible for zero data retention (ZDR), but Covered Models are subject to restrictions.

Wherever you deploy, keep your guarded JSON parse in place, because the API doesn't validate this input and it can reach you partial or invalid.